The smoke test for a public library's reading-list agent only checks that starting a Claude Managed Agents session returns success. It passes, yet the agent's runs then fail. The workspace has review by Anthropic's staff turned off.

With Anthropic Human Review off, a workspace runs sessions only if it is on Claude Platform directly, uses Enterprise Frontier Safeguards for the organization itself, and has no user profile attached. When a workspace can't run sessions, creating one or sending one a message usually returns a 400 error with the code `workspace_human_review_disabled`.

"Usually" matters for this test. In some workspaces the request succeeds and the session fails when it runs, so the test should also confirm that the session actually runs. Using a workspace with Anthropic Human Review on avoids these limits.